Can an older .xls spreadsheet, an XML export or a WebP picture be given to Claude to process in Anthropic's sandbox? On the Claude API, each of those is supported. The .xls and XML files count as data, alongside .xlsx, CSV and JSON. WebP counts as an image, alongside JPEG, PNG and GIF. Text files such as .md, .txt, .js and .py, among others, form the third group. These are the supported file types for upload to the code execution tool.